**Troubleshooting the Claude Cookbook memory and context management notebook**

These entries cover the Python notebook published May 22, 2025, which demonstrates Claude's memory tool and context editing and defaults to Claude Sonnet 4.6 (`claude-sonnet-4-6`).

**Imports of `anthropic` or `dotenv` fail.**
Check that the install cell ran. There are two ways to get the dependencies, and either one is enough:

```python
%pip install -q -r requirements.txt
```

```python
%pip install -q anthropic python-dotenv ipykernel
```

Note the naming difference: the package is called `python-dotenv`, but the import is `from dotenv import load_dotenv`.

**The setup cell stops with a `ValueError` about the key.**
This check is deliberate, and it runs before the SDK client exists:

```python
if not API_KEY:
    raise ValueError("ANTHROPIC_API_KEY not found. Copy .env.example to .env and add your API key.")
```

Only when a key is available does the cell reach `client = Anthropic(api_key=API_KEY)`. To fix the error, confirm that a `.env` file sits in the notebook's directory. If it is missing, run `cp .env.example .env`. Copying is half the job: you must also edit the new file and add your Anthropic API key, which you get from https://console.anthropic.com/. Then rerun the cell so that `load_dotenv()` reads the file.

**You cannot tell whether context editing has done anything.**
Context editing automatically manages a growing conversation, and one of its strategies clears old tool results. The helper `print_context_management_info()`, defined in `demo_helpers.py`, makes this visible. It displays clearing statistics such as tokens saved and tool uses cleared, which show you when context editing triggers.